**Q: I remember `claude remote-control` just quitting if I ran it in a freshly cloned repo. Do I still have to trust the folder some other way first?**

No. Claude Code 2.1.284 (September 28, 2026) improved `claude remote-control` so that, in a folder you haven't trusted yet, it asks for workspace trust on the terminal instead of exiting. Workspace trust is your confirmation that you trust the folder Claude Code is about to work in.

```bash
claude remote-control
```

The question appears on the terminal where you ran the command, so answer it there. If the command still exits in an untrusted folder, check `claude --version`, because the exit was the behavior before 2.1.284.